**Claude refunds in the EEA and the UK**

The 14-day refund for paid Claude plans applies to customers in the European Economic Area (EEA) and the United Kingdom (UK). A customer in either region may receive a refund within 14 days of purchase. The amount is prorated according to use, so it reflects how much of the plan has been used. The option may be available in the customer's Settings in Claude.